**I need to validate model choices before my bedrock-runtime service sends a browser toolset request. What's the full allowlist, by family?**

Amazon Bedrock (bedrock-runtime) lists 13 models for the browser use tool through the Messages API:

- **Fable:** Claude Fable 5.2, Claude Fable 5.1, Claude Fable 5
- **Mythos:** Claude Mythos 5.2, Claude Mythos 5.1
- **Opus:** Claude Opus 5.6, Claude Opus 5.5, Claude Opus 5, Claude Opus 4.8
- **Sonnet:** Claude Sonnet 5.6, Claude Sonnet 5.5, Claude Sonnet 5
- **Haiku:** Claude Haiku 5.5

Leave Claude Mythos 5 off, because it isn't listed for bedrock-runtime. This allowlist covers requests that declare `browser_toolset_20260801` on bedrock-runtime only; other platforms have their own lists.